**Deadline drafts in a newsroom**

On election night, editors at a regional news site wait on a tool that turns vote tallies into draft updates. It runs Claude Opus 5.6 through Claude Models on Google Cloud (Anthropic managed). The developer has considered a different model just for busy evenings but would rather keep the one that editors already trust.

Fast mode fits. It launched for Claude Opus 5.6 on Claude Models on Google Cloud (Anthropic managed) on December 21, 2026, and it provides faster output at premium pricing. One field turns it on:

```json
{
  "model": "claude-opus-5-6",
  "speed": "fast"
}
```

Since the faster output costs more, the developer could add `speed: "fast"` only to deadline requests and leave it off routine jobs, such as overnight archive summaries, where nobody is watching the screen.